**Authentication to my MCP server is failing somewhere and I can't tell whether Claude Code or the server is at fault. How can I see what's going on?**

Two techniques appear in the plugin-dev toolkit's MCP authentication reference. The first is starting Claude Code in debug mode:

```bash
claude --debug
```

In the output, look for authentication header values (which are sanitized), OAuth flow progress, token refresh attempts and authentication errors.

The second is testing authentication separately, by calling the HTTP endpoint with curl:

```bash
curl -H "Authorization: Bearer $API_TOKEN" \
     https://api.example.com/mcp/health
```

That request should return 200 OK. The host and the `/mcp/health` path are the reference's example, so substitute your own server's endpoint.